**A pairing conversation about starting sessions in Claude Managed Agents (beta)**

*Junior:* So far I've passed `agent=agent.id` in Python. Is a string the only option?

*Senior:* It's one of three. The string gets you the latest version. An object with `type: "agent"` pins a version, and an object with `type: "agent_with_overrides"` alters the configuration for the session you're creating.

*Junior:* What goes into that last one?

*Senior:* The agent's `id`, a `version` if you want something other than the latest, and whichever of `model`, `system`, `tools`, `mcp_servers` and `skills` you want to differ.

*Junior:* I'd like to see how our agent does on `claude-sonnet-5-6` with no system prompt.

*Senior:* Then write this:

```python
session = client.beta.sessions.create(
    agent={
        "type": "agent_with_overrides",
        "id": agent.id,
        "model": {"id": "claude-sonnet-5-6"},
        "system": None,
    },
    environment_id=environment.id,
)
```

Afterwards, `session.agent.model.id` and `session.agent.system` tell you what was resolved.

*Junior:* Our agent's model has an `inference_geo` pin. That's the geography serving model requests, right? Does it survive?

*Senior:* That's what it is, and in this call it doesn't survive. Your `model` object replaces the agent's in full, and because yours omits `inference_geo`, the pin is cleared for this session. Requests then follow the workspace's `default_inference_geo`.

*Junior:* And if I want a pin on this session?

*Senior:* Include `inference_geo` inside the override's `model`. The value is validated against the workspace's `allowed_inference_geos` when the session is created.